The map from Linear session to Claude session is the one piece of state the Linear × Claude Managed Agents bridge quickstart keeps, and it lives in memory. It exists so that Stop can interrupt the right run. After a restart the bridge has no record of runs started earlier, so Stop says exactly that instead of claiming a stop that did not happen. Reply routing never depends on the map and still reads session `metadata`. For production, skill.md recommends keeping `linear_session_id → session.id` in Redis or a database.